Having Claude Code check its UI work against a design requires the ability to render what was built and capture it as a screenshot. Terminal users get that by installing either the Chrome extension or a Playwright MCP server, whereas the Desktop app already includes it. With that covered, supply the design image and follow with `implement this design, then take a screenshot of the result, compare it to the original, and fix any differences`. The prompt library's name for this is "Implement from a screenshot and self-check".